A Claude connector's tool can succeed at an upload or download and still have its result treated as an error, or go unread, if the MCP server wraps that result in an unexpected HTTP status. For servers that implement `io.modelcontextprotocol/files`, the experimental extension behind Claude's file uploads and downloads, the way to avoid this is to deliver each result with status `200`.